A podcast-production service emails "Your show notes are ready" whenever the agent's turn ends. Producers complain that the email also arrives after they press Cancel, pointing to half-written notes.

The cause is the stop reason. In Claude Managed Agents, a turn halted by a `user.interrupt` event ends with `stop_reason: end_turn`, the same value carried by a turn that finishes on its own. No stop reason is specific to interruption. A drain loop, meaning code that reads the event stream until the turn ends, cannot tell the two cases apart from `stop_reason` alone.

The client has to track that it sent the interrupt. With the TypeScript SDK's beta method:

```ts
let interrupted = false;

// In the Cancel handler
interrupted = true;
await client.beta.sessions.events.send(sessionId, {
  events: [{ type: 'user.interrupt' }],
});
```

When `end_turn` arrives, the service sends the email only if `interrupted` is false.